**Enterprise Search: One Query Across a Company's Tools**

Enterprise Search is a plugin in the Claude marketplace. It searches all of a company's tools in one place, so that a user can find anything held in email, chat, documents or wikis without switching between apps.

The plugin treats the company's tools as one searchable knowledge base rather than as separate stores of information. A single query covers seven kinds of tool simultaneously:

1. Chat
2. Email
3. Cloud storage
4. Wikis
5. Project management
6. CRM
7. Ticketing

The plugin's marketplace listing describes two stages between a question and its answer. The first is decomposition. The user asks a question in natural language, and Claude breaks it into targeted searches across every connected source. A connected source is one of the company's tools that has been linked to the plugin. The second stage is synthesis, in which Claude combines the results of those searches into a single coherent answer.

These two stages explain how one question can stand in for several manual searches. A person working by hand would open the chat app, then the mailbox, then the wiki, and would assemble the findings afterward. With Enterprise Search, Claude runs the targeted searches across the connected tools and then does the assembly, and the user reads one answer.